A freelance analyst is reviewing a client's search ads in Claude and wants more than the ad accounts. He would also like to look at the client's website analytics, its Google search data and its tag setup in the same place.

Beyond Google Ads and Microsoft Advertising, the Adspirer Search Ads plugin for Claude can read three more Google products: Google Analytics 4, Search Console and Tag Manager. There is a condition. The plugin reads them when the user connects them, so the analyst has to connect each one that he wants included. Adspirer's marketplace listing describes this access with the word "read", in contrast to the ad campaigns, where it speaks of managing bids, budgets and ad copy.